**The Python reference bootstrap endpoint for Claude in Office**

The Python reference bootstrap endpoint sits at `claude-for-msft-365-install/examples/python-bootstrap` in Anthropic's anthropics/financial-services GitHub repository. It is a minimal FastAPI implementation of the Claude in Office `/bootstrap` endpoint. When a request arrives, it validates the caller's Entra ID token. It then returns the `skills` and `mcp_servers` for that employee, chosen from a simple RBAC (role-based access control) table in which the first matching rule is the one applied.